**I'm reading two sets of refresh rules for Anthropic OAuth apps and can't tell which wins. My app only logs people in with their Claude account.**

Follow the rules written for signing in with Claude, which is in beta. The refresh rules under "OAuth endpoints and parameters" and "Refresh the OAuth tokens" cover billing connections only, and sign-in replaces them with its own set:

- Each refresh returns a new `refresh_token`, and the old one stops working with no grace period.
- Refreshes go one at a time.
- After no response, a 429, or a 5xx, retry with the same token, honoring any `retry-after` header.
- A newer sign-in can end earlier tokens when both have `offline_access` and only sign-in scopes.
- A refresh can narrow `scope` to a subset of what the person approved.